An Autopilot cluster uses Cloud DNS for GKE, so the sandboxes chart of self-hosted Claude Managed Agents needs one more line in `cma-values.yaml` there: `gke: {dns: cloudDns}`. The same line applies to any GKE cluster on Cloud DNS. A cluster running NodeLocal DNSCache needs a different line, which includes the cluster IP of the `kube-dns-upstream` Service. Print that IP first:

```bash
kubectl -n kube-system get svc kube-dns-upstream -o jsonpath='{.spec.clusterIP}'
```

Then substitute it for the placeholder in `gke: {dns: nodeLocalCache, kubeDnsUpstreamIP: <address>}`.